**How much freedom do I have to edit request fields when handing a refused turn to a different model?**

The same freedom that a fallback credit retry gives you, plus `resumption` itself. With Resumable Messages on the Claude API (beta, header `resumption-2026-10-08`), a retry after an `available_on_other_model` refusal can change `resumption` and any field that a fallback credit retry can change. Those fields are listed in the fallback credit table called "Fields that must match", in two rows: "Can change" and "Can be removed, not added". The allowance is identical whether the other model takes over the turn or starts it again. Separately, the retry sets `model` to one that a fallback credit retry allows and omits `fallbacks`.